A client calls on Friday with a suspected breach, and Dmitri's firm wants to start right away. The firm was recently approved for a tier of Anthropic's Cyber Verification Program (CVP), the program that lets verified security professionals use Claude with fewer interruptions from cyber safeguards. Dmitri suggests using that access for the client now and handling the paperwork afterward.

That plan puts the firm's membership at risk. Serving customers through a service or product without explicit approval violates the CVP terms and is grounds for removal from the program. A tier approval covers internal use, such as security work on the firm's own code, products, and infrastructure. Work for customers is external use and needs a separate approval for each service or product. Dmitri's firm should apply in the Verification Portal (portal.anthropic.com/programs) and keep its CVP access out of client work until the approval arrives.